The Summary chart in the claude-api skill's full eval report viewer should have short, readable y-axis ticks. A tick like `6.838607594936709` means a formatter is missing. The chart must also present lower-is-better metrics, such as latency, cost and error rate, as lower-is-better. If the chart or its colour scale implies that higher is better for them, the viewer's first impression will be backwards.